Permitting arrays alone in the `structuredContent` field of tool results would have treated a symptom in the Model Context Protocol (MCP). The underlying problem was that tool schema types were artificially held to `type: "object"`. Accepting any valid JSON Schema addresses that cause: it makes JSON Schema 2020-12 fully usable, brings the specification in line with its stated JSON Schema support, and avoids piecemeal patches. This was the reasoning of SEP-2106, created 2026-01-06 and at Final status.